A systems administrator at a school district wants to see which calling rules apply to teachers as a set of users, change those rules at the start of term, and review that set's phone configuration. Zoom Phone covers this with its Groups APIs, which have three endpoints in the granular OAuth scopes reference of the partner-built Zoom plugin (anthropics/knowledge-work-plugins). A granular scope is the permission string matched to an endpoint.

Getting group policy details needs `phone:read:group_policy`, and updating group policy needs `phone:update:group_policy`. Getting group phone settings uses a different resource name, the singular `group_setting`, so its scope is `phone:read:group_setting`. Each takes an `:admin` or `:master` suffix:

```
phone:read:group_policy:admin
phone:update:group_policy:admin
phone:read:group_setting:admin
```

The `:master` forms are `phone:read:group_policy:master`, `phone:update:group_policy:master` and `phone:read:group_setting:master`. Her tool calls all three endpoints, so she requests one scope for each.